Issued too late, scoped too narrowly, never refreshed, never released: these four operational failures are how legal holds go wrong, according to the Litigation Counsel plugin (`litigation-legal`) in anthropics/claude-for-legal. It notes that the notice is templated, and it ranks the hold as the most mechanical high-stakes document that in-house counsel writes. One skill, `/legal-hold`, owns all four phases of the process, namely issue, refresh, (release) and track.